**Q: A seat quota change in our Claude Compliance API feed shows null next to one of the seat types. Does that mean we have zero of those seats now?**

No. A null quantity means that item is unlimited or unmetered. Changes to the organization's subscription seat quotas appear in `GET /v1/compliance/activities` as a `subscription_item_quotas` entry in the `updates` array of a `claude_organization_settings_updated` activity. Its `current_value` maps each seat type to a quantity immediately after the change, and `previous_value` gives the same kind of map for the moment before it.

Keep two nulls apart when parsing. A null inside the map marks an unlimited or unmetered item, while the `current_value` and `previous_value` fields themselves are also optional and nullable.